**My team lead says we should hold off on Claude in Chrome until it reaches general availability. Has that happened, and in which Claude Code version?**

It has happened. Claude in Chrome became generally available with Claude Code 2.1.198, which was released on July 1, 2026. If general availability was the milestone your lead was waiting for, that version and date are the ones to cite, and any note saying that Claude in Chrome is not yet generally available describes the period before that release.

To see whether your own Claude Code install is at that version or a later one, run this command:

```bash
claude --version
```